A wedding-planning agent works with guest lists while it looks up venues and opens vendor pages. The developer wants to know which site restrictions keep data in and which only improve the answers.

In Claude Managed Agents (beta), both web tools take an `allowed_domains` list, and the list does a different job on each.

On `web_fetch`, it is a security control. Any URL that the agent fetches can carry data to the site it points to, so the list should name only the vendor sites the agent needs.

On `web_search`, it decides where results come from. Results include text from pages, so the list also limits whose text reaches the agent, and it should hold sites the developer trusts to be accurate. It does not keep the query private: the search query reaches the search provider no matter which sites are listed.